`prospect` is the prospecting skill of the Common Room plugin for Claude. It distinguishes net-new companies, represented as ProspectorCompany, from existing accounts, represented as Organization. The skill supports iterative refinement and lookalike search, as in "find companies like [X]". A user can also paste a list to qualify it against their ICP (ideal customer profile) and then save the fits to a segment.